Moving desktop automation between the Claude API, Microsoft Foundry (hosted on Anthropic), and either Google Cloud offering (Anthropic managed or Google managed) leaves model support unchanged. Five models are in beta there: Claude Haiku 4.5, Sonnet 4.6, Opus 4.5, Opus 4.6, and Opus 4.7. Fourteen more have available status: Haiku 5.5; Sonnet 5, 5.5, and 5.6; Opus 4.8, 5, 5.5, and 5.6; Mythos 5, 5.1, and 5.2; and Fable 5, 5.1, and 5.2. These statuses describe the computer use tool as reached through the Messages API.